`MessageCreateParams::new` in the Claude API Rust SDK (beta) builds a message request from three arguments: the model, the messages and `max_tokens`. Passing the result to `client.messages().create()` sends it, and `message.text()` returns the reply text.

```rust
use anthropic::Client;
use anthropic::types::messages::{MessageCreateParams, MessageParam};

#[tokio::main]
async fn main() -> anthropic::Result<()> {
    let client = Client::from_env()?;

    let params = MessageCreateParams::new(
        "claude-opus-5-6",
        [MessageParam::user("What is the capital of France?")],
        16000, // max_tokens
    );
    let message = client.messages().create(&params).await?;
    println!("{}", message.text());
    Ok(())
}
```